**Q: To change one setting on a Claude Tag Slack channel, I can send just that setting and the others stay as they are, right?**

Yes. Update Slack Channel in Anthropic's beta API is a partial update of the settings that the channel stores.

```
POST /v1/organizations/claude_tag/slack_channels/{id}
```

A setting you leave out is unchanged. Sending a setting as null is different from omitting it: null clears the setting, so the channel inherits it. The request also succeeds or fails as a whole, because if any value is refused, no setting in the request is stored. One kind of conversation cannot be updated at all: a group direct message takes no settings, and the request returns 400.